Every request from a greenhouse-monitoring dashboard fails with an API error, and the cause is one line: the developer copied "4.8" from a slide and typed `claude-opus-4.8` as the model.

These Claude model IDs put a hyphen where the version name has a dot. Claude Opus 4.8 is `claude-opus-4-8`, Claude Sonnet 4.6 is `claude-sonnet-4-6`, Claude Haiku 4.5 is `claude-haiku-4-5`, and Claude Fable 5.1 is `claude-fable-5-1`.

The pattern helps in spotting a typo, but it is no recipe for building IDs. Only exact IDs from Anthropic's model catalog should be used, since a guessed or assembled ID that is wrong causes an API error. The Models API, which returns live information about models, can confirm the corrected string from the Python SDK:

```python
m = client.models.retrieve("claude-opus-4-8")
m.display_name  # "Claude Opus 4.8"
```